**We archived an environment last week, yet Claude Tag API responses for our channel still show its ID. Is that a bug?**

It's expected. The Claude Tag API (beta, Claude Enterprise only) checks `environment_id` only when you write it. If the environment changes afterward, responses keep returning the value that was stored. The `model` setting, which is the default model for sessions, works the same way: it's checked on write and then returned as stored, even if the model changes later.

A value in a response therefore shows what was saved, not that it would pass the check today. Writing that archived environment's ID now would return `400`. To move the channel off it, send an active environment's ID (`env_`) in an update.